**Can a single setting both add one action and remove another on my Claude browser agent? Say console reading on, navigation off.**

Yes, one `configs` value handles both in the beta SDK browser toolset. Here `MyBrowser` is your own driver class, and it has to implement `read_console`, since enabling an unimplemented member is a configuration error unless the class overrides `execute`.

```python
browser = MyBrowser(
    backend, configs={"read_console": {"enabled": True}, "navigate": {"enabled": False}}
)
```

The TypeScript form is:

```typescript
const browser = new MyBrowser(backend, {
  configs: { read_console: { enabled: true }, navigate: { enabled: false } }
});
```

Only those two members appear because only their settings change. Leave every other member out.